After switching to unified Claude (chat and Cowork combined), Claude Desktop users will find the Code tab and the model picker where they were before. The files Cowork produced remain too, because the folder it saved work to is still there. To locate it, open **Settings** and look for **Storage folder**. To see which folders on your computer you previously let Cowork access, check the list named **Trusted folders**.